**Q: Can I browse a whole chapter of diagnoses in Claude, say everything endocrine, without a search term?**

Yes. Claude's ICD-10 connector has a `get_by_category` tool that navigates ICD-10-CM diagnosis codes at two levels. A single letter selects a chapter, so "E" brings up Endocrine diseases. A 3-character value selects a category, so "E11" narrows things to Type 2 Diabetes. You could ask Claude to show the diagnosis codes in chapter E and then follow up with category E11. This tool covers diagnosis codes. To browse ICD-10-PCS procedure codes by anatomical system, the connector provides a separate tool called `get_by_body_system`.